Per-message effort is a Claude Platform feature for changing the effort level partway through a conversation. Effort is the setting that steers how much a model thinks under adaptive thinking, the mode that is always on in Claude Fable 5.1. With per-message effort, making that change mid-conversation does not invalidate the prompt cache.